**Captured output from `mcpdo` is full of color escape codes. How do I turn them off?**

Set `NO_COLOR` to any non-empty value. It disables ANSI styling in human-readable output for two parts of the MCP Inspector package: the CLI client and `mcpdo`, the separate, experimental connection client.

```bash
export NO_COLOR=1
```

For `mcpdo`, it affects all `--format text` output, which is the same as passing `--plain`. For the CLI (`mcp-inspector --cli`), it affects the sign-in prompt written to stderr. Because any non-empty value counts, even `NO_COLOR=0` removes the styling, so leave the variable unset or empty to keep color. The web and TUI clients are not among its readers.